**Example 200 response from Get Bundle Repositories**

Get Bundle Repositories, the beta Claude API endpoint that lists a Claude Tag Bundle's GitHub repositories, answers a successful request with HTTP status 200 and a body like this:

```json
{
  "bundle_id": "capp_011CZkZjLP1cWxj5EtMmdgbq",
  "read_only_repositories": [
    "acme/docs"
  ],
  "repositories": [
    "acme/api",
    "acme-labs/*"
  ],
  "type": "bundle_repositories"
}
```

This Bundle grants Claude read-only access to `acme/docs`. It grants write access to `acme/api` and to every repository that Claude's GitHub App reaches in the `acme-labs` organization.